**Building a new Word file in JavaScript or TypeScript**

A brand-new .docx file, with no existing document to modify, can be produced from code. The script assembles Document, Paragraph and TextRun components in JavaScript or TypeScript, and `Packer.toBuffer()` turns them into .docx output. The tool behind this is docx-js, the choice that Anthropic's docx skill makes for document creation in the resume-generator demo of claude-agent-sdk-demos. The skill has Claude read its `docx-js.md` reference completely before writing the script.